Each month, an operations analyst at a Claude Enterprise consultancy reports how many new Claude add-ons colleagues created. She downloads the whole catalog and filters it by date in a spreadsheet.

The List Plugins endpoint of the Claude API, `GET /v1/organizations/plugins`, can filter by creation time for her. Four optional query parameters set the bounds: `created_at[gt]`, `created_at[gte]`, `created_at[lt]` and `created_at[lte]`. Each takes an RFC 3339 timestamp, and they can be combined to form a window. For March 2026 she pairs a lower bound with an upper bound:

```bash
curl -G https://api.anthropic.com/v1/organizations/plugins \
    --data-urlencode 'created_at[gte]=2026-03-01T00:00:00Z' \
    --data-urlencode 'created_at[lt]=2026-04-01T00:00:00Z' \
    -H 'anthropic-version: 2026-10-21' \
    -H "Authorization: Bearer $ANTHROPIC_API_KEY"
```

Only Claude Enterprise organizations have the Plugins API; Claude Platform (Claude Console) organizations and those with HIPAA readiness enabled do not.